**We're planning subscriptions on GoCardless, and a teammate told me the GoCardless plugin for Claude helps with recurring billing as well as writing the code. Is that true, and what else is it good for?**

Your teammate is right on both counts. The Claude marketplace listing for the GoCardless plugin names four uses: generating integration code, setting up payment pages, handling recurring billing, and following best practices for error handling and security. For a subscription project, that means you could use the plugin from Claude for the integration code and the recurring billing, and also for the payment page. The best-practice guidance covers two stated topics, error handling and security.